**Is a cease-and-desist letter the right tool?**

A user may ask for a cease-and-desist (C&D) letter when their own enforcement policy points to a soft letter or to filing directly. To catch that mismatch before any draft exists, Claude is instructed to compare the facts with the practice profile's `When we send a C&D`, `When we send a soft letter first` and `When we just file` entries, raise the match, and ask whether the user still wants a C&D or prefers the alternative. The check belongs to Step 5 of send mode in Anthropic's `/ip-legal:cease-desist` skill.